Take an SQL injection flaw that lets an attacker read and change data, but only after logging in. The impact is serious, yet the login requirement keeps it below Critical. The same holds when an exploit depends on a victim's action, or when the damage is only partial, such as data that is readable but cannot be altered. Claude Security, a beta on Enterprise plans, rates findings like these as High.